To tell the Claude API which RBAC Group to remove, a Claude Enterprise organization places the group's ID at the end of the request URL. For a group with the ID `rbac_group_012rppKaSVsmTo6NqRDXQXNF`, the request is:

```
DELETE /v1/organizations/rbac_groups/rbac_group_012rppKaSVsmTo6NqRDXQXNF
```

That final segment is the string path parameter named `rbac_group_id`, and the beta Delete RBAC Group endpoint has no other path parameter. The API cannot delete identity-provider groups (source type `"scim"`) as long as a directory is connected.